A hobbyist runs a greenhouse control program inside a virtual machine whose display was left at a very small size. He connects Claude through the computer use tool, where his code supplies screenshots and performs the mouse and keyboard actions that Claude requests. Clicks go wrong across every screen, with no common direction, and rewording the instructions changes little.

Consistently poor click accuracy most likely means the resolution is too low. The baseline to try is 1280x720, so he should set the virtual display to that size and rerun the same tasks. Going far higher is not the answer either: resolutions above 1920x1080 are best avoided because of performance issues. General desktop tasks suit 1024x768 or 1280x720, and web applications suit 1280x800 or 1366x768. If he moves to a higher resolution later, he needs to make sure coordinates are accurately scaled.